**Removing Anthropic's access to an S3 bucket**

The IAM roles of a customer-owned Amazon S3 bucket are what you remove to end Anthropic's access under Enterprise Frontier Safeguards (EFS, beta). Use the tool that created them: CloudFormation, Terraform or your own tooling. This is the last step of stopping use of the bucket. Afterward, Sealed Safety Data stays in the bucket until you delete it. If the bucket holds Transcripts and Safety Cases, its lifecycle rules keep expiring those files until you change the rules.